A developer-education lead is preparing a workshop on on-call automation and wants a realistic incident document to show attendees, without exposing her company's internal procedures to a room of strangers as teaching material or writing one from scratch.

Anthropic's claude-cookbooks repository on GitHub has one. The file `managed_agents/example_data/sre/runbooks/oom.md` is a sample runbook, a written procedure for handling a known kind of incident, titled "Runbook: OOMKilled / OutOfMemoryError". It is example site reliability engineering (SRE) data for the cookbooks on Claude Managed Agents, Anthropic's hosted runtime for stateful, tool-using agents.

The runbook deals with Kubernetes containers killed for running out of memory. It has three parts: the symptoms, a four-step triage covering the cause of the kill and the memory settings in the deployment manifest, and a fix delivered as a pull request against the infrastructure repository.